Automatic validation against a schema is convenient, but the helper that offers it in the Python and TypeScript Claude SDKs, `messages.parse()`, looks at the first `text` block of a response. Structured JSON belongs in the last `text` block. That difference rules the helper out for requests that combine structured outputs with server tools, for example a travel lookup that runs web search and returns schema-shaped JSON. Such requests should be sent with `messages.create()` and `output_config: {format: {...}}`.